Publishers who distribute a Model Context Protocol (MCP) server through PyPI or NuGet satisfy the MCP Registry's ownership verification in the package README, whereas npm publishers do it in `package.json`. If `mcp-publisher publish` stops with "Registry validation failed for package", the README is the place to look. The Registry, which is in preview, expects it to contain the server name in a marker written as either a line or an HTML comment, in this form:

```text
mcp-name: <server-name>
```